**Traffic, mark, bucket, profile: four things that change separately**

Ending Enterprise Frontier Safeguards (EFS) for a customer on Claude Platform touches four things, and changing one doesn't always change the others.

*Traffic.* A customer leaves EFS when the platform sends their requests through the workspace without EFS. That workspace brings its own settings for storage, retention and Anthropic Human Review, and it uses neither the customer's bucket nor their key. A customer who holds their own bucket is asked before the move.

*The eligibility mark.* This mark sits on the customer's user profile and covers both EFS and zero data retention (ZDR). The platform removes it only when it won't serve the customer with ZDR. Removal also has a limit: if Anthropic approved the customer's own application as well, that approval survives, and the profile field `programs.efs` can keep its value or get it back. Rerouting is then the act that ends EFS through the platform.

*The customer-held bucket.* Moving traffic leaves the bucket and any key attached to the customer's linked workspace, meaning the workspace linked to their user profile. Archiving that workspace is what detaches the bucket, and archiving can't be undone.

*The user profile.* Deleting the profile removes the mark too, but the API guards the operation with two conditions. It refuses the request until every linked workspace is archived, following the steps for an attached user profile. Where a bucket was attached, it also refuses until a 3-hour wait has passed.